Falling a week behind on call logging before a pipeline review does not require working through the days one by one. Several days of external meetings from Google Calendar can be matched to Salesforce contacts and drafted as activity logs in one batch, which the user then reviews. The same workflow that covers today's calls also covers such a backlog in Claude in Chrome, available to everyone on a paid plan.